# Decision Guide: Does Get RBAC Group Fit the Task?

Get RBAC Group is a Claude API endpoint that fetches one RBAC Group by its ID. Three questions settle whether it is the right call.

**Is the organization a Claude Enterprise organization?** The RBAC Groups API, Get RBAC Group included, is restricted to Claude Enterprise organizations. If the answer is no, the endpoint is not available.

**Is the group's ID already known?** The request is `GET /v1/organizations/rbac_groups/{rbac_group_id}`, so the lookup is by ID and returns that single group.

**Does the response contain the needed information?** The endpoint returns an `RBACGroup` object. The example 200 response shows these fields:

| Field | Example value |
|---|---|
| `id` | `"rbac_group_012rppKaSVsmTo6NqRDXQXNF"` |
| `created_at` | `"2024-10-30T23:58:27.427722Z"` |
| `name` | `"Engineering"` |
| `role_ids` | `["rbac_role_016J8xVtKpDq3Wy9ZmN2hR4s"]` |
| `source_type` | `"direct"` |
| `type` | `"rbac_group"` |
| `updated_at` | `"2024-10-30T23:58:27.427722Z"` |

An administrator who holds a group ID and wants its name, its role IDs or its timestamps can read them from fields like these. In the example, both timestamps are strings, the name is `"Engineering"` and the source type is `"direct"`.

When all three answers are yes, this curl command makes the call:

```bash
curl https://api.anthropic.com/v1/organizations/rbac_groups/$RBAC_GROUP_ID \
    -H 'anthropic-version: 2026-10-21' \
    -H "Authorization: Bearer $ANTHROPIC_API_KEY"
```